The platform's mark on a customer's user profile, in Enterprise Frontier Safeguards (EFS) onboarding on Claude Platform, works as an attestation to Anthropic. It says that the platform established the customer's eligibility in the way the EFS terms require, and that the platform holds the required records. Both statements need to be true when the mark is set. Anthropic might audit the records behind it.